Claude tells her what to do, and Beatriz does the clicking. That has been the routine for this wedding photographer whenever she has a tedious chore on her computer: describe the screen, read the advice, carry it out by hand, report back. She would like Claude to take on the hands-on part.

Claude Cowork has an option for that. In Cowork, where people collaborate with Claude on shared workspaces and long-running tasks, users can let Claude use their computer. This fits because her chore happens on her own machine. The Claude Help Center article to follow is "Let Claude use your computer in Cowork," and the same collection includes "Use Claude Cowork safely," which Beatriz can read before she starts.